A developer about to create user profiles for Enterprise Frontier Safeguards (EFS) on Claude Platform on AWS should stop and ask their account team before creating any. The same instruction holds on every cloud platform, and the AWS offering is explicitly one of them. The steps that this developer may have seen for covering an entire application with a single profile belong to the whole-application path, which is for Claude Platform.